**Changing who belongs to an RBAC Group in Claude Enterprise**

Adding a User to an RBAC Group through the Claude Platform Organization API takes a `POST` to `/v1/organizations/rbac_groups/{rbac_group_id}/members` (Add RBAC Group Member), and a `GET` there shows the members (List RBAC Group Members). Taking a User out puts the user's ID in the path: `DELETE /v1/organizations/rbac_groups/{rbac_group_id}/members/{user_id}`, named Remove RBAC Group Member. If an identity provider provisioned the group, giving it source type `"scim"`, the API cannot change its membership by adding or removing anyone.